Someone comparing two consecutive Claude API requests may find that `system` changed and suspect a fault, since on preserved-thinking models such as Claude Fable 5.2 that kind of change normally invalidates reasoning. The difference is legitimate if the conversation is new, if the user asked for a reset, or if the request follows compaction and carries no thinking blocks. These are the deliberate boundaries where a fresh render is allowed. Marking them in logs lets the reader tell them from accidental edits; everywhere else the stored prompt is replayed.